Marisol, a financial analyst, talked through a revenue forecast with Claude in Excel on Monday. On Tuesday she opens Claude in PowerPoint on the same laptop to build slides, and that conversation is nowhere in the list. She had heard that all the Claude add-ins share one storage area, so she assumes something broke.

Nothing is broken. Claude for M365 saves every conversation against three things: the user identity, the organization, and the Office app where it began. The chat history list shows a conversation only when all three match the session in use. Sharing one browser store is therefore different from sharing one history list. Marisol's identity and organization match in PowerPoint, but the app does not. To reread Monday's discussion, she opens the add-in in Excel on that laptop, under the same identity and organization.